**How many tags fit on one Claude project? And once a tag key is archived, its tag stops counting, yes?**

The cap is 16, and archived ones still count. After an Admin API request that sets project tags (a beta feature), the project can hold at most 16 tags, including any whose tag key has been archived. A project that carries 10 tags from active keys and 6 from archived keys is already full.

You can make room, because the Admin API still lets you remove an archived tag key's value from a project. Be sure before you do it: while the key is archived, you can't give the project a new value for it.